**Per-model effort, effort ceiling, and compaction window**

Three options in Claude Code can be set for one model without touching the others. `effortLevel` picks `"low"`, `"medium"`, `"high"`, or `"xhigh"`. `maxEffortLevel` caps how high the model's effort can go. `autoCompactWindow`, which needs v2.1.288 or later, sets the model's auto-compact window. Write any combination under the model's name in `~/.claude/settings.json`, `.claude/settings.json`, `.claude/settings.local.json`, or managed settings. The key that holds these entries, and has no value until something sets it, is `modelSettings`.